**Seeding a memory document from Terraform: how do I stop later applies from clobbering it?**

Tell Terraform to ignore the `content` argument. Agents edit memory documents during sessions, so a configuration that also manages a document's content can overwrite what they wrote. With the Anthropic Terraform provider, add this block inside the `anthropic_beta_memory` resource:

```hcl
lifecycle {
  ignore_changes = [content]
}
```

Decide per document who owns it. The block belongs on documents that agents own, such as notes that an agent builds up as it works. Each of those `anthropic_beta_memory` resources needs its own copy of the block. Without it, an agent's edits to that document are at risk of being replaced by the text in your configuration.